**State both fields of `injection_location`**

`injection_location` controls whether a Claude Managed Agents (beta) vault environment variable credential is inserted into request headers, request bodies or both. A create request without the object enables both locations, and an update alters only the fields it sends. Always name the two fields:

```json
{"header": true, "body": false}
```

A key in a body is more exposed, since bodies are often built from content the agent reads. Header-only injection has a limit: code can still use the key on every host the credential allows.